**Size limit for Claude Code artifacts**

A Claude Code artifact is a web page that Claude Code publishes from a session to claude.ai, and its rendered size is capped at 23 MiB. Any page larger than 16 MiB requires Claude Code v2.1.348 or later. When a publish fails because of size, large embedded images are the usual cause.